The founder of a small apparel label assumes that sending a much larger rival a stop-it letter costs nothing, since the worst case is being ignored. The pre-delivery gate in the cease-desist skill of the ip-legal plugin (Anthropic's claude-for-legal repository), a warning shown before the draft is delivered, says otherwise. It calls the text "a draft for attorney review — not a letter to send" and names three consequences.

First, a cease-and-desist letter can trigger a declaratory judgment action in a jurisdiction of the recipient's choosing, and a well-funded recipient can use it as an invitation to pick a hostile forum. Second, overbroad or bad-faith assertions can be used against the sender: §43(a)(1)(B) claims, Rule 11 sanctions, and attorneys' fees under the Lanham Act / Copyright Act. Third, it starts a dispute that may not settle cheaply.